**Known rough spots when wrapping MCP servers**

*Anything that the automatic conversion can't handle? I have several internal MCP servers going onto one agent.*

Two cases take extra work when you declare MCP tools as custom tools in Claude Managed Agents (beta).

The first is a name clash. Names must be unique within an agent, so if a payroll server and a calendar server each offer `export`, define a wrapper yourself under a prefixed name such as `payroll_export` and have it call the server's original `export` tool. Don't use `mcp__` or `ant__` as the prefix, since both are reserved.

The second is generated schemas. A generator such as Pydantic can factor schemas into `$defs`, and the API rejects reference keywords such as `$ref` anywhere in `input_schema`. Inline those schemas before declaring the tool.